In the Activity Feed of Anthropic's Compliance API, a comment saved with a Security posture attestation leaves no trace: the text is not recorded, and nothing marks that a comment exists. Changing a comment requires saving the attestation again. The feed logs that save like any other save with the same value, normally with the `action` value `renewed` (`changed` is also possible on or before October 23, 2026, UTC).